`latency-optimize` is the sibling workflow of `cost-optimize` for projects built on the Claude API. It is the one to choose when response time, not spend, is the constraint. The two address different goals: `cost-optimize` cuts cost per completed task, while `latency-optimize` deals with how long responses take. The distinction has practical weight because several cost levers, batch processing above all, add latency.